**Imported project instructions that apply right away**

A translator's firm has turned on automatic import in Claude Desktop. She opens a project and finds that instructions from her computer's earlier third-party sessions, including an old style rule for a former client, are already in effect. She expected to approve them first.

The managed setting is `claudeAiImport`, and the option inside it is `automatic3pImport`. From Claude Desktop v20.12914.0 (2026-12-31), with `automatic3pImport` on, project instructions copied from the computer's earlier third-party sessions were used at once, without the user's review.

For the translator, this means reading the copied instructions herself and correcting what is out of date, since no review step comes first. For the administrator, it means telling staff before turning `automatic3pImport` on that their earlier project instructions will apply immediately.